A consultant auditing a genealogy website's old repositories wants one search that catches every first-generation Claude model name left in config files. She needs the complete list of IDs to look for.

Anthropic retired seven IDs together on November 6, 2024. Four were Claude 1 models: `claude-1.0`, `claude-1.1`, `claude-1.2` and `claude-1.3`. Three were Claude Instant models: `claude-instant-1.0`, `claude-instant-1.1` and `claude-instant-1.2`. This search covers all seven:

```bash
grep -rnE 'claude-1\.[0-3]|claude-instant-1\.[0-2]' .
```

Retired means the model is no longer available, so any match that still reaches the Claude API fails: the Messages API returns a 404 `not_found_error`. The recommended replacement for each match is `claude-haiku-4-5-20251001`. The date applies to Anthropic-operated platforms such as the Claude API, while partner-operated platforms such as Amazon Bedrock set their own retirement schedules.